**Decision Guide: Missing Data in an S&P Global Corp Dev Tear Sheet**

When profiling an acquisition target for a corporate development (Corp Dev) team, the tear-sheet skill in the S&P Global plugin has Claude run six queries: target profile, financials, segments and customers, relationships and competitive landscape, valuation and peers, and ownership. Results are saved at once in `/tmp/tear-sheet/` as `company-profile.txt`, `financials.csv`, `segments.csv`, `relationships.txt`, `valuation.csv` and `peer-comps.csv`. Several instructions depend on what comes back.

**Are a query's results incomplete?** Claude is to break the query apart and follow up.

**Was segment data returned?** If it was, the Revenue Mix & Customer Profile section opens with a table whose columns are Segment, Revenue ($M), % of Total and YoY Growth, and a qualitative customer analysis of 2-3 sentences sits below it. If it wasn't, `segments.csv` is skipped and the customer analysis takes the table's place.

**Is customer data sparse?** The analysis addresses customer concentration, customer type (enterprise, SMB or consumer), geographic mix and, if known, contract structure (subscription, transactional or license). With little data, Claude is told to write what it can infer from the business description and relationships.

**Did the user name comparable companies?** Comps supplied by the user are the ones queried. Without them, Claude uses the competitors tool to find 3-5 public peers and retrieves four measures for each: EV/Revenue (NTM), EV/EBITDA (NTM), revenue growth % and EBITDA margin %. EV stands for enterprise value and NTM for next twelve months.

**Is ownership data available?** The ownership query runs data permitting. Whatever it yields is added to `company-profile.txt`, since ownership has no intermediate file of its own.